At an agricultural co-op, a crop-planning assistant does its own work on one model and phones a second model for a second opinion on tricky rotation plans. The developer swapped the main model from Claude Opus 5.5 to Claude Fable 5.2, left the second model on Claude Fable 5.1, and every request now fails with a 400 error.

The second-opinion setup is the advisor tool, which is in beta on Claude Platform. The main model is the executor, and the model it consults is the advisor. A Claude Opus 5.5 executor accepts several advisors, Claude Opus 5.5 and Claude Fable 5.1 among them, so the old pairing was valid. A Claude Fable 5.2 executor accepts only Claude Fable 5.2 or Claude Mythos 5.2, and any other advisor returns a 400 error. Set the advisor's `model` to `claude-fable-5-2` or `claude-mythos-5-2` in the same change that updates the executor.